# Troubleshooting Excel and PowerPoint Files Generated in the Claude App

**The dashboard looks plain in the chat preview.**
Previews in the Claude chat display only the basic structure of a generated file. They leave out details such as working formulas, conditional formatting with color scales, frozen header rows and typography. Download the Excel and PowerPoint files and open them to judge their full quality and to keep editing with complete fidelity.

**Claude is not producing a working Excel dashboard.**
Check whether code execution and file creation is enabled in settings. Claude needs it to create dashboards that contain formulas, charts, conditional formatting and interactive elements.

**The downloaded files are tidy but visually cautious.**
This matches Claude's default, which is a professional but conservative aesthetic. If the files need visual impact, give explicit direction about palette, typography and hierarchy. Examples include:

- "Choose a sophisticated color palette with unexpected combinations that still feel trustworthy"
- "Use premium typography with strong hierarchy—this should look expensive"
- "Design like you're preparing this for a major foundation's investment committee."

Adding "portfolio-worthy execution" or "consulting-grade quality" to the prompt also activates higher design standards.

**Claude raises issues with the spreadsheet before creating charts.**
Expect this step when uploading program data. Claude identifies missing values, inconsistent formats and outliers in the file, and it proposes fixes ahead of the visualization work.